Binder Gauntlet, a skill for de novo miniprotein binder design in the anthropics/life-sciences repository, gives Claude a rule for choosing where to attach additions to a binder. Claude recommends the terminus that is solvent-exposed and ≥ 15–20 Å from the interface with the target. That end is the one suggested for His/Strep tags, Fc, albumin-binding domains or PEG. When neither terminus meets both conditions, Claude is to say so, since this changes how the protein can be made and half-life-extended.